**What values can `result` take on a GitHub token import?**

*I'm writing a switch statement over compliance events and want full coverage.*

There are eight. The `github_token_import` activity in the Claude Compliance API (`GET /v1/compliance/activities`) logs a user's attempt to import a personal GitHub access token for Claude Code, and its required `result` is one of these:

- `"imported"`
- `"failed_internal"`
- `"rejected_feature_disabled"`
- `"rejected_invalid_credential"`
- `"rejected_missing_repo_scope"`
- `"rejected_tenant_not_ready"`
- `"rejected_zdr_policy"`
- `"unspecified"`

Five of them share the `rejected_` prefix, which is handy for grouping rejections. The other three are the success value `"imported"`, the failure value `"failed_internal"`, and `"unspecified"`, which needs its own branch.